A lab technician has a data-cleaning program, a long protocol manual, and a blank results template, and she needs to decide where each belongs in the folder she is assembling for an agent. Her folder is an Agent Skill, a package of instructions and resources built around the required SKILL.md file. Beyond that file, the open Agent Skills specification defines three optional folders.

The `scripts/` folder holds executable code, so the cleaning program goes there. The `references/` folder holds documentation that the agent loads on demand, which suits the manual. The `assets/` folder holds templates and other resources, including her results template. All three folders are optional, and a skill that needs none of them can consist of SKILL.md alone.